**Rubric and pairwise judges in agent evals**

A rubric judge scores an output against written criteria, and a pairwise judge compares two outputs. In evals of Claude agents that act on an environment, these LLM judges have a limited role. They are layered on top of programmatic end-state checks, which inspect what the agent left in its workspace, and they cover only taste dimensions that a check can't see. Examples are readability, minimality of the diff and quality of the PR description.